Two engineers at a podcast-editing startup disagree in a code review. One has added a hard-coded reasoning allowance to a new show-notes feature to keep spending predictable. The other thinks that new code shouldn't carry such a number at all.

The allowance is extended thinking (`thinking.type: "enabled"` with `budget_tokens`), which is deprecated, and it fits two cases only. The first is getting thinking from a model that rejects adaptive thinking. The second is keeping older budget-setting code alive until it can be migrated.

A new feature is not the second case, so the model decides the matter. If it accepts adaptive thinking, the show-notes feature should use adaptive thinking, even when that model would also accept a budget. The first engineer's wish to control depth and cost is then met by adjusting effort. On Claude 4.7 and later, a budget returns a 400 error.